**Pasting team conventions into every browser session**

Tomás leads a mobile app team. Whenever he starts a Claude Code task at claude.ai/code, he pastes in the team's coding conventions, assuming the cloud knows nothing about them.

The pasting is unnecessary if those conventions are already committed. A Claude Code cloud session works from a fresh clone of the repository, and these parts of the repo arrive with the clone:

- `CLAUDE.md`
- `.claude/rules/`
- `.claude/skills/`
- `.claude/agents/`
- `.claude/commands/`

Tomás can keep the conventions in those locations and stop repeating them.

Some kinds of session load less. A cloud thread in a project can skip skills, agents and commands. PR Steward sessions and Approvals classifier runs also load less of the repository's configuration, so he shouldn't count on the full set there.